**Gmail `.env` configuration for the Email Agent Demo**

The `.env` environment file of Anthropic's Email Agent Demo, a sample email client powered by Claude and the Claude Code SDK, sets five variables for Gmail. They cover the Anthropic API key, the Gmail address, a 16-character Gmail App Password (never the regular password), and the IMAP host and port. The credentials are plain text, so run the demo only locally.

```env
ANTHROPIC_API_KEY=your-anthropic-api-key
EMAIL_USER=your-email@gmail.com
EMAIL_PASSWORD=your-16-char-app-password  # NOT your regular password!
IMAP_HOST=imap.gmail.com
IMAP_PORT=993
```